Three moments trigger a model pairing check in Claude Managed Agents (beta): saving the agent, creating a session, and starting a consultation. A failure at the first two returns a 400 validation error. At the third, only that consultation fails while the session carries on. The check compares the agent's model with the model it consults: the consulted one needs a minimum capability level and must be at least as capable as the agent's. The advisor tool's model compatibility table lists what is valid for the `advisor` setting, which is unavailable on Amazon Bedrock.